`type` `inline` on a thread's `agent` in Claude Managed Agents (beta) marks an inline agent: one defined by a workflow, the program an agent writes to run many agents. Its system prompt is the one the workflow wrote, not the session agent's. Its name and description also come from the workflow, and if the workflow supplied no name, the server assigns one. The model is inherited: an inline agent uses the model of the session agent, which is the agent the session runs.